Images, PDFs, and other binary or structured blocks receive different treatment in the two kinds of session transcript from Anthropic's Compliance API. In a local session, run on a user's machine, each such block is replaced by a placeholder `text` block, for example `[image content not shown]`, with `truncated` set to `true`. In a remote session, run in the cloud, non-text blocks are omitted. Raw file bytes are never returned for either kind.